**Turning off the single-use check on identity tokens**

*Our token source can't rotate fast enough and we keep getting `jti_reused`. Can I switch that check off for only one rule?*

It can be switched off, but the setting applies to the whole issuer. In Workload Identity Federation for the Claude API, JWTs that carry a `jti` claim may be exchanged once by default, and a repeat fails with `jti_reused`. You can disable `check_jti` on the federation issuer, the resource (`fdis_...`) that registers your OIDC identity provider with your Anthropic organization.

Treat this as a last resort for sources that cannot rotate often enough. Disabling `check_jti` strips replay protection from every federation rule on that issuer, including rules whose workloads rotate their tokens without trouble.